What to do first, what is still unknown, and what was or was not searched are the questions answered at the end of an incident brief in Anthropic's legal plugin. Next steps are numbered by priority, the most urgent at the top, under "Recommended Immediate Actions". Matters not yet known that need determining are collected under "Information Gaps". An account of the searches made, including anything unavailable, appears under "Sources Checked", the final heading in the incident template of the `/brief` skill.